The Gradle line `implementation('us.zoom.meetingsdk:zoomsdk:6.7.2')` is the representative Android dependency given in the Android setup notes of the React Native Meeting SDK skill, part of the partner-built Zoom plugin in the GitHub repository anthropics/knowledge-work-plugins. It comes from the SDK package example and names version 6.7.2 of the Zoom Meeting SDK artifact `zoomsdk`.

```gradle
implementation('us.zoom.meetingsdk:zoomsdk:6.7.2')
```

The notes advise always verifying it against the app's own React Native/Gradle/Kotlin compatibility matrix.